**`environment_variables` update entry**

The `environment_variables` entry in an `environment_updated` activity (Claude Compliance API, `GET /v1/compliance/activities`) reports that an environment's variables were changed. It holds key counts only and never variable names or values. `previous_num_keys` and `current_num_keys` are the totals before and after, `num_added_keys` and `num_removed_keys` count additions and removals, and `num_changed_keys` counts variables whose value changed.

```json
{
  "type": "environment_variables",
  "previous_num_keys": 4,
  "current_num_keys": 5,
  "num_added_keys": 2,
  "num_removed_keys": 1,
  "num_changed_keys": 1
}
```